# Design note: supporting per-message effort across Claude platforms

**Context.** A client library sends Claude Messages API requests through several platforms and needs per-message effort. This beta feature changes the effort level mid-conversation through a `system` message with empty `content` and an `output_config.effort` value.

**Platform coverage.** The feature has beta status on each of these: Microsoft Foundry, Claude Models on Google Cloud (Anthropic managed and Google managed), Claude Platform on AWS, Amazon Bedrock, Amazon Bedrock (`bedrock-runtime`) and the Claude API.

**Decision 1: choose where the beta value goes by platform.** The value is `mid-conversation-output-config-2026-07-01`, normally sent as a beta header. The Amazon Bedrock InvokeModel API (`bedrock-runtime`) is the exception, and expects it in an array in the request body:

```json
"anthropic_beta": ["mid-conversation-output-config-2026-07-01"]
```

**Decision 2: check platform and model together.** The two Bedrock offerings support different models:

| Platform | Models with per-message effort |
| --- | --- |
| Amazon Bedrock | Claude Fable 5.1, Claude Mythos 5.1, Claude Opus 5.5 |
| Amazon Bedrock (`bedrock-runtime`) | Claude Fable 5.2, Claude Mythos 5.2, Claude Fable 5.1, Claude Opus 5.6, Claude Opus 5.5, Claude Sonnet 5.6 |

Claude Opus 5 appears in neither row, although it supports the feature on the Claude API.

**Decision 3: do not rely on one error string for unsupported models.** A model without the feature, such as Claude Fable 5, returns a 400 error reading `output_config.effort requires a model that supports per-turn effort; this model does not`. Amazon Bedrock words it differently: those models, and Claude Opus 5 as well, return `Extra inputs are not permitted`. The same phrase ends the error for a missing beta header, so on Bedrock the library's error handler should report both possible causes.